**Signing in to and out of an MCP server from the shell**

Authorizing a configured MCP (Model Context Protocol) server through OAuth doesn't require Claude Code's interactive `/mcp` panel. Whether the server is HTTP, SSE, or a claude.ai connector, the flow can be started from the command line with `claude mcp login <name>`, for instance `claude mcp login sentry`. When the goal is the reverse, removing the OAuth credentials that were stored for a server, the command is `claude mcp logout <name>`, as in `claude mcp logout sentry`.